Another of Sam's sessions sent over notes about a broken build, but his terminal shows a single shortened line. He wants the whole text before deciding what to do next.

Claude Code displays an incoming cross-session message, text written by Claude in another of your sessions, as a one-line preview. Sam has three ways to see all of it:

- Press `Ctrl+O` to open the transcript viewer, where the full text appears under the sender's session name.
- In fullscreen rendering, click a preview line that leaves part of the message out, and it expands in place.
- Start the session with `--verbose`, which shows the full text instead of the preview.

If Claude is busy and hasn't received the message yet, Sam scrolls to the end of the transcript and finds it under `Waiting to be delivered`. That list requires Claude Code v2.1.309 or later.